`str_replace_based_edit_tool`, paired with the type `text_editor_20250728`, turns on the Claude API's text editor tool:

```json
{"type": "text_editor_20250728", "name": "str_replace_based_edit_tool"}
```

No `input_schema` belongs in this declaration, since the tool is Anthropic-defined and its input format is built into the model. One optional field can be added, `max_characters`, which caps the output of the `view` command, the command that returns file contents or a directory listing. The tool is client-executed, so the developer's code performs the file operations.